Two people on one finance team want different things from Tres Finance. The accountant needs a new entity's whole past activity in the ledger, and the treasurer only wants to see what the wallets hold today.

A Commit, the step that pulls on-chain data into Tres Finance, has a mode for each of them. Full data collection gathers the full transaction history and current balances. It is slower, but it produces a complete ledger, and it is used for first-time or complete onboarding and for historical backfill. That is the accountant's choice.

Balances only gathers just the current asset balances, with no transactions. It is much faster and suits an up-to-date snapshot or preparation for a quick balance validation, which fits the treasurer. The `tres-data-collection-commit` skill in the TRES Finance plugin for Claude Code asks which mode to run before it triggers anything.